**Changing only some fields of an external key config**

A caller who wants to alter part of an external key config in the Claude API sends just the fields that should change. Anything left out of the request keeps its current value, because the update is partial. The request goes to the config's own path, with its ID filled in:

```
POST /v1/organizations/external_keys/{external_key_id}
```

The beta endpoint with this behavior is Update External Key.